MCP Connections - Automations.app, the Claude marketplace plugin of 12 MCP connection skills, is shown with the developer tier Verified. The marketplace explains the label this way: "Verified plugins come from developers whose identity Anthropic has verified." The developer named on the listing for this plugin is Automations.app.